High acceptance paired with low usage points to training, a lower acceptance rate points to better prompts, and sessions over a token threshold call for alerts. Applied to sample Claude Code data, that logic produces three items: "Conduct MultiEdit Training", "Optimize Write Tool Prompts" and "Implement Cost Guardrails", the last with alerts set at sessions exceeding 5,000 tokens. The underlying numbers are illustrative only. The list forms the Recommendations part of the sample Claude Code Productivity Report in Anthropic's `claude-code-monitoring-guide` repository.